**Q: Which Anthropic products can I get a BAA for?**

Anthropic provides a Business Associate Agreement (BAA) that covers its HIPAA-ready commercial services. Examples include use of Anthropic's first-party API, Claude in Microsoft Foundry, and Claude Enterprise plans. The agreement comes with conditions: customers of these HIPAA-ready services are subject to certain configuration requirements, and there are limits on which features and integrations are available to them. Coverage also takes action on your side. A standard Claude Enterprise plan has no BAA coverage until the organization's Primary Owner activates HIPAA compliance and accepts the BAA, and not every API feature is covered.